Couples chat with a wedding-planning assistant for months, and every request to the Claude API carries the accumulated conversation. The developer finds a recipe in Anthropic's cookbook for pruning old history on the client side, meaning in the app's own code before the request is sent, and prepares to paste it in.

One check has to come first. The client-side prune recipes in Anthropic's cost guide and cookbook do not account for preserved thinking. Appearing in those materials is therefore no assurance that an edit to the history is valid.

On the question of which conversation-history edits are valid, the Preserved thinking page governs. The developer should list each edit that the recipe would make to earlier turns, compare it with that page, and keep only the edits that it allows. Where the recipe and the page disagree, the page decides.